Scopes define the reach of an Enterprise Admin API key. The key manages a Claude Enterprise organization, and it does so through the APIs that its scopes cover. A Claude Enterprise organization is the kind for using Claude apps such as claude.ai. The comparable credential in a Claude Console organization, which is for building with the Claude API, is the Console Admin API key.